Ten is the input token figure that Anthropic's Python example shows for one user message, `Hello, world`, counted for the model `claude-opus-5-6`. Getting such a figure ahead of a request takes two steps with the Anthropic Python SDK: pass the model name and the messages, then read the `input_tokens` attribute of the result. The method that does the counting is `client.messages.count_tokens`.

```python
from anthropic import Anthropic

client = Anthropic()
prompt = [{"role": "user", "content": "Hello, world"}]
count = client.messages.count_tokens(model="claude-opus-5-6", messages=prompt)
print(count.input_tokens)  # 10
```